**What Claude is told when summarizing chunks for search**

Summaries meant for retrieval are requested with three inputs: a brief description of the whole knowledge base, the heading of the chunk, and the chunk's text. The instruction also states the length and the purpose:

```
Please provide a brief summary of the above content in 2-3 sentences. The summary should capture the key points and be concise. We will be using it as a key part of our search pipeline when answering user queries about this content.
```

This is the chunk-summarization prompt that Anthropic's Claude Cookbook guide on retrieval augmented generation, published July 2, 2024, sends to `claude-haiku-5-5`.